The `voice` setting in Claude Code is an object that turns on voice dictation and determines how the dictation key behaves. It is allowed in any settings file: user, project, local, or managed. You don't have to write it by hand, since running `/voice` makes Claude Code write the object for you. By default `voice` is unset, which leaves dictation off. Voice dictation requires a claude.ai account.

```json
{
  "voice": {
    "enabled": true,
    "mode": "tap"
  }
}
```